Marta owns the Claude Team organization at a twelve-person architecture studio. Her colleagues keep messaging her to ask which add-ons they may use while drafting proposals in claude.ai and Cowork, and she has been answering one person at a time from a list in her notebook.

That decision has a home in the product. Owners of a Claude Team or Enterprise organization decide which plugins members can use in claude.ai and Cowork from **Organization settings > Plugins & skills**, at https://claude.ai/admin-settings/skills. Marta can open that page as an Owner, review what the studio already has, set each plugin's availability, and add the studio's own plugins. On Enterprise, members whose role includes managing the organization's plugins can do this work too. Depending on the layout, the starting point in **Organization settings** is labeled **Plugins & skills** or **Plugins**.